# Questions and Answers: Prebuilt Zoom Video UI in the Zoom Plugin for Claude

**Which part of the Zoom plugin covers ready-made video interfaces?**
The `ui-toolkit/web` skill does. It belongs to the partner-built Zoom plugin in the `anthropics/knowledge-work-plugins` repository and serves as a reference for the Zoom Video SDK UI Toolkit.

**When is the skill meant to be used?**
Its place is after routing to a web video workflow, when the developer would take prebuilt React UI over building a fully custom Video SDK interface. The front matter sets `user-invocable: false` and lists triggers such as "ui toolkit", "zoom ui", "prebuilt video ui", "video conferencing ui" and "uitoolkit".

**What does the toolkit do for the developer?**
In the skill's description, it is a pre-built video UI library for the web that renders a complete conferencing experience from minimal code. Video layouts, controls and participant management do not have to be built, which sets it apart from the raw Video SDK.

**Who is it recommended for?**
The skill names four situations: wanting a complete video solution quickly, needing Zoom-like UI consistency, preferring not to build custom video UI, and needing standard features such as chat, share and participants.

**Is any server work still needed?**
Yes. JWT (JSON Web Token) authentication is required, and tokens are generated server-side.

**What should be checked if a session fails to join?**
JWT authentication, which the skill identifies as the most common issue.